**Do env-var vault credentials work on self-hosted sandboxes?**

*We run Claude Managed Agents with a `self_hosted` environment, and I assumed vault features were identical to `cloud`.*

They differ here. The `environment_variable` vault credential type, which gives the sandbox a placeholder and swaps in the real secret at egress, is not yet supported in self-hosted sandboxes. The alternative is a custom tool, which is a tool that your own application runs. The agent emits an `agent.custom_tool_use` event. If the call is allowed, your orchestrator makes the authenticated call with the credential it already holds and returns a `user.custom_tool_result` event. The secret stays with your orchestrator, and the sandbox never sees it.